**Q: Can a Claude Code mod detect that the user collapsed the band above the prompt?**

Yes, through `e.props.isCollapsed` in your `ui.render` hook, the hook that returns what your mod draws. The hook keeps running while the band is collapsed, even though the band hides its output and shows one dim row instead.

The flag is useful when your mod displays something the user has to answer. A mod can't expand the band, so read `e.props.isCollapsed` and show that content somewhere else only while the band is collapsed. Mind the version: `isCollapsed` requires Claude Code v2.1.321 or later.